After Claude responds to a task, three separate checks apply. Looking at the output itself is Product Discernment, examining the way Claude went about the task is Process Discernment, and asking whether its behavior best serves the person's need is Performance Discernment. In the AI Fluency Framework taught on Claude Academy, these checks together make up the Discern step of the Description-Discernment loop, which comes right after Describe.